Measuring latency and lowering it are treated together in the Claude Platform documentation. A developer who wants faster responses from the Claude API can read how to take the measurement and then go through the listed ways to bring latency down. The path to follow is `test-and-evaluate/strengthen-guardrails`, which leads to `https://platform.claude.com/docs/en/test-and-evaluate/strengthen-guardrails/reduce-latency.md`, the Reduce Latency page.